**What comes back when Claude needs a tool**

Three pieces of information describe a tool call from Claude: which tool to run, an identifier unique to the call, and the arguments. In Anthropic's calendar example with `claude-opus-5-6`, the tool is `create_calendar_event` and the arguments are:

```text
{'title': 'Sync', 'start': '2026-03-30T10:00:00', 'end': '2026-03-30T10:30:00', 'attendees': ['alice@example.com', 'bob@example.com']}
```

The Messages API delivers these as `name`, `id` and `input` inside a `tool_use` content block, and signals the situation by setting the response's `stop_reason` to `"tool_use"`.